An analytics lead adds web search to a research agent and finds that its sessions no longer get a worker.

The openshell-policy reference in anthropics/claude-quickstarts does this on purpose. Its ceiling, a signed file giving the most network access a kind of agent may hold, governs only traffic that enters the NVIDIA OpenShell sandbox. Claude Managed Agents dials MCP servers itself, and web search and web fetch run on Anthropic's side, so the ceiling governs none of them. A self-hosted environment also has no allowlist for MCP servers.

The `admit` step therefore refuses a session that has any of these, unless the session's profile sets `outside_routes`. The lead can set that, accepting ungoverned traffic, or remove the tool. One timing limit applies: `admit` looks when a work item arrives, so a session updated afterwards is caught at the next work item.